**`conflict_error` (409) in Claude Managed Agents**

`conflict_error` is the error type that Managed Agents endpoints (beta) return with HTTP status 409. It means the request conflicts with the current state of the resource. One example is updating an agent with a stale `version`. Code should recognize a conflict by checking for status 409. It should never match on the error's `message`, because that text can change.